**I write the prompt myself, so why would screen contents be a risk when Claude drives a desktop?**

Your prompt isn't the only input. With the beta computer toolset in Anthropic's Python and TypeScript SDKs, Claude's next action is steered by what appears on the screen. A web page or a notification can therefore try to get Claude to type in the wrong window or set off an action with real effects. Handle all on-screen content as untrusted, and count window titles and clipboard text as part of it. Don't execute such content, and don't forward it without checking it first. The SDK doesn't apply this precaution for you; it belongs to your driver (the code operating the desktop) and your deployment.